**Q: Can I switch the active agent in the middle of a session, or must I start a new one? And how do I undo an override I've applied?**

Use `applyFlagSettings()` in the Claude Agent SDK for TypeScript; no new session is needed. Version 0.3.161 made it live-apply `agent` changes. Switching the active agent, or passing `null` for `agent` to reset it, takes effect on the next turn of the running session.

For undoing overrides more generally, version 0.2.132 let `applyFlagSettings()` accept `null` on top-level keys, which clears the flag-settings override for that key. The two abilities have different minimum versions: clearing with `null` needs 0.2.132, and live agent switching needs 0.3.161.